**File creation on Claude Mobile**

File creation, part of Claude's code execution and file creation capability, is supported on Claude Mobile, meaning both Claude for iOS and Claude for Android. On Free, Pro, Max and Ultra plans, you can turn it on or off in the app: open the side menu, tap the gear (or your initials or photo) to reach Settings, select "Capabilities", and use the Code execution and file creation toggle.